The first 2 hours of a freshly created workspace may produce no record of Anthropic personnel accessing its data, even when the workspace was created with Enterprise Frontier Safeguards (EFS) on. For companies offering EFS on Claude Platform, Claude Platform on AWS, or Claude Models on Google Cloud (Anthropic managed), such a workspace has the Compliance API recording feature enabled before any request arrives. The delay is the one every workspace in the customer-traffic organization can see: Access Transparency may take up to 2 hours to start recording after it turns on.